The Messages API, part of the Claude API, relaxed two restrictions on conversation turns on October 8, 2024. First, consecutive `user` messages or consecutive `assistant` messages were combined into a single message, where they had previously caused an error. Second, the opening input message no longer had to carry the `user` role. Both adjustments concerned the order in which `user` and `assistant` turns appear in a request.